**How do I stop one server in `managed-mcp.json` from loading? Leave it off the allowlist?**

Use the denylist. In Claude Code, a server defined in the administrator-deployed `managed-mcp.json` file is kept from loading by a matching entry in `deniedMcpServers`, and that entry can sit in either managed settings or user settings.

Leaving the server out of `allowedMcpServers`, the allowlist, usually won't block it, because servers in that file generally don't need to be allowlisted. The one case where a `managed-mcp.json` server does require an `allowedMcpServers` entry is when its definition uses `${VAR}` expansion somewhere outside `env`. If you are upgrading users from v2.1.304 or earlier, review any servers you were blocking through the allowlist alone.